# Lab exercise: predict which credential Terraform will use

This exercise practices the credential lookup of the Anthropic Terraform provider on the Claude API. Start from a block that names no credential:

```hcl
provider "anthropic" {
  organization_id = "00000000-0000-0000-0000-000000000000"
}
```

**Round 1.** The shell exports `ANTHROPIC_AUTH_TOKEN`, `ANTHROPIC_API_KEY` and `ANTHROPIC_PROFILE`. The provider stops at the first credential it finds, so `ANTHROPIC_API_KEY` wins. The token comes second among these three, and the named profile third.

**Round 2.** Unset those three variables and leave only the federation environment variables. The provider now uses federation. The active profile is consulted last, and only when every other source is empty.

**Round 3.** Export everything again, then add `profile`, `api_key` or `auth_token` to the block. The block's credential is used, because it sits at the top of the order.

**Round 4.** Delete `organization_id` from the block and export `ANTHROPIC_ORGANIZATION_ID` in its place. This doesn't satisfy the requirement. The provider reads `organization_id` and `workspace_id` from the provider block alone. `ANTHROPIC_ORGANIZATION_ID` and `ANTHROPIC_WORKSPACE_ID` are federation environment variables that belong to the credential, as do a profile file's settings with those names. In a profile, `workspace_id` says which workspace to sign in to.

**Round 5.** Restore the block and export an API key from a different organization. Nothing is planned:

```text
the configured credentials belong to organization 11111111-..., but the
provider is pinned to organization_id = 00000000-...; refusing to plan or
apply. Use credentials for that organization or update organization_id
```

This ownership check precedes every plan and apply. There are two ways out: supply credentials from the pinned organization, or change `organization_id` if the pin itself is wrong.